**Q: I mostly use a NanoDrop and would love to standardize the output. Which Allotrope field names match the columns I see, like A260 and the 260/280 ratio?**

The field classification guide of the instrument-data-to-allotrope skill (Bio-Research plugin, anthropics/knowledge-work-plugins) has a table mapping NanoDrop spectrophotometer columns to Allotrope Simple Model (ASM) fields. Sample Name becomes `sample_identifier`. A260 and A280 both map to `absorbance`, recorded with the wavelength. Concentration goes to `mass_concentration`, the 260/280 ratio to `a260_a280_ratio`, and Pathlength to `pathlength`. The guide notes that its instrument mappings are derived from the Benchling allotropy library and advises consulting the parser source code for your specific instrument for authoritative mappings.